**Authentication choices in Claude for Foundation Models**

*What are my options for credentials in the Swift package? API key only?*

There are three, and all go through the `auth:` parameter of `ClaudeLanguageModel`, the entry point of the beta Claude for Foundation Models package:

- `.appAttest` lets you ship with no back end, using Apple's App Attest service.
- `.proxied` sends requests through a back end that you run.
- `.apiKey` is for iterating while you develop.

A development setup looks like this:

```swift
ClaudeLanguageModel(name: .sonnet5, auth: .apiKey("YOUR_API_KEY"))
```

Change to `.appAttest` or `.proxied` before release. A key bundled in a shipped app can be extracted by anyone and used for requests billed to your account.